MCP helpers, for working with the open MCP standard, were added to the Anthropic Ruby SDK in version 1.41.0 on 2026-05-13, together with support for the cache diagnostics beta. Version 1.56.0 (2026-07-16) added support for MCP Tunnels and a session delta accumulator helper for `agent.message` previews. Cache diagnostics became generally available in version 1.74.0 on 2026-09-28.